**Porting a Python script over to Claude in Microsoft Foundry. Is `model` still just the name of the model I want?**

On Foundry, `model` holds the name of your deployment. By default a deployment takes the model ID as its name, such as `claude-opus-5-6` for Claude Opus 5.6, so the two often look identical. If someone chose a custom name in the Foundry portal, send that name instead. The C# and Go SDKs spell the parameter `Model`.

```python
from anthropic import AnthropicFoundry
from azure.identity import DefaultAzureCredential, get_bearer_token_provider

token_provider = get_bearer_token_provider(
    DefaultAzureCredential(), "https://ai.azure.com/.default"
)
client = AnthropicFoundry(
    resource="example-resource",
    azure_ad_token_provider=token_provider,
)
message = client.messages.create(
    model="claude-opus-5-6",  # deployment name
    max_tokens=1024,
    messages=[{"role": "user", "content": "Hello!"}],
)
```

Check this value when you see `Model not found`, `Deployment not found`, or `Invalid model parameter`; confirming it is part of the fix for all three.